**Can I recover a Claude Tag Bundle's old instructions from the Activity Feed?**

Not from the Bundle update event. `ccr_agent_proxy_profile_updated` (a "proxy profile" in event names is a Bundle) tells you that the instructions changed, but it doesn't carry their text.

What it gives you is `updated_fields`, which names the changed parts of the Bundle in the feed's own vocabulary. An instructions edit shows up as `system_prompt_addendum`. A repository change shows up as `github_installation_permissions`, and a plugin change as `plugin_ids`. If you're filtering for instruction edits on Bundles, match `system_prompt_addendum` on this event type. Keep in mind that the Claude Tag API is in beta and limited to Claude Enterprise organizations.